A phishing-investigation tool on Amazon Bedrock shortens old email excerpts in the conversation as a case grows. It ran on Claude Mythos 5.1. In a trial of Claude Mythos 5.2, available only to organizations verified through Anthropic's verification programs, long cases start returning 400 errors.

The requests are failing the prefix check, which fails when `system`, `tools`, or earlier messages change mid-conversation and thinking blocks are then sent back. On Claude Mythos 5.2, such a request gets a 400 error. On Amazon Bedrock, that error is a breaking change from Claude Mythos 5.1.

Code that makes those changes between requests should run the prefix check test against `claude-mythos-5-2`: a session with the `thinking-binding-controls-2026-08-01` beta header and `prefix_mismatch_behavior: "drop_block"`, logging `input_transformations`. The developer fixes every `prefix_binding_mismatch` entry and keeps the history append-only, which also keeps the prompt cache warm.